**Questions students ask before the AI Fluency for students quiz**

*How much time should I set aside?*
Claude Academy shows a duration of 6 minutes for the final quiz of its course "AI Fluency for students".

*What will I be asked about?*
The questions go back over the course's themes. One is the 4D Framework. Another is the use of AI as a learning partner and in career planning. The quiz also covers the meaning of being the human in the loop. If you are deciding what to reread beforehand, those themes are the ones to choose.

*What do I get when I pass?*
Passing the final quiz earns the course's completion badge, which is placed in your account.

*Where can I see the badge afterwards?*
You view it in the same account that it was added to.

*Can I show the badge to someone else?*
Yes. A learner who holds the completion badge for "AI Fluency for students" can share a verifiable link to it. If a teacher, a classmate or a prospective employer asks whether you finished the course, that link is what you can send.

*I have reached the quiz but see no badge. Why?*
The badge is added once the quiz has been passed. Until you have a passing result, the step that adds it to your account has not happened yet.